**Running code between turns in V2 sessions**

Processing one response before sending the next message was made easier on TypeScript Agent SDK 0.2.x by an interface that kept input and output apart. Dispatching a message was one call and streaming the reply was another, which left a clear place for logic between turns. Those calls were `send()` and `stream()` of the V2 session API, an unsupported interface that no longer ships as of 0.3.142.